The path `/v1/messages/count_tokens` belongs to token counting, the Claude Platform feature that measures a message before it is sent. It accepts the same structured inputs used to create a message and responds with a total in `input_tokens`. In the Anthropic Python SDK, the `messages.count_tokens` method makes the call:

```python
import anthropic

client = anthropic.Anthropic()

response = client.messages.count_tokens(
    model="claude-opus-5-6",
    messages=[{"role": "user", "content": "Can you write a formal proof?"}],
)

print(response.json())
```

The returned number is an estimate, so the input tokens used when the message is actually created can differ by a small amount.